# Name that model: four riddles about the current Claude lineup

Each clue describes one of Claude Fable 5.2, Claude Opus 5.6, Claude Sonnet 5.6, and Claude Haiku 5.5. Prices are base rates per million input / output tokens. Effort is the parameter that steers how much a model thinks, and the knowledge cutoff is the date through which its knowledge is most extensive and reliable.

**Riddle A.** "Leave effort unset on the Claude API and I run at `high`."
This is Claude Fable 5.2, the only one of the four with that default. It costs $8 / $40, has Moderate latency, and has a June 2026 cutoff.

**Riddle B.** "My cutoff is June 2026, yet my default effort is `medium`."
Two models share the June date, and Fable 5.2 is ruled out by effort. The answer is Claude Haiku 5.5, rated Fastest and priced from $0.10 / $0.50.

**Riddle C.** "My knowledge is reliable through October 2026, and my latency is Moderate."
Claude Opus 5.6 fits, at $4 / $20 with `medium` effort by default.

**Riddle D.** "I also reach October 2026, but I am rated Fast."
That leaves Claude Sonnet 5.6, at $2 / $10 and `medium` default effort. Its training data cutoff is October 2026 too.

**A riddle with no single answer.** "I have a 1M-token context window and write up to 128K tokens on the synchronous Messages API." All four models can say this, so the clue eliminates nobody.

**A bonus clue.** "My spec row shows no default effort." None of the four qualifies. A Claude model with no such value does not support the effort parameter.